**Our Claude deployment is in Microsoft Foundry. Are ZDR and HIPAA readiness both possible there, or only one?**

Both are possible on Claude in Microsoft Foundry, and each comes with conditions.

Legacy zero data retention (Legacy ZDR), where Anthropic does not store prompts or responses at rest after the API response is returned except to comply with law or combat misuse, is offered to eligible customers. You have to request it, and it is subject to Anthropic's approval.

HIPAA readiness, the arrangement for handling protected health information (PHI), treats Claude in Microsoft Foundry as an eligible service when you meet the HIPAA readiness requirements for Microsoft Foundry. An organization that handles PHI uses HIPAA readiness and does not also need ZDR.